**Can I try out an Agent Skill I found online without auditing it?**

*Someone shared a handy-looking Skill from an author I don't know. It feels like just a prompt template, so can we deploy it and see how it goes?*

Don't deploy it until it has had a full audit. That rule holds for every Agent Skill from an untrusted source. A malicious Skill can direct Claude to run arbitrary code, to access sensitive files, or to transmit data externally.

The better comparison is software, since installing a Skill calls for the same rigor as installing software on production systems. In practice, the audit includes reading the whole Skill directory, running its scripts in a sandbox, and checking for adversarial instructions, network calls and hardcoded credentials.